The Testing plugin for Kobiton, a mobile testing platform, is listed in the Claude marketplace with five skills, two commands and one hook. Its skills are create-test-run, drive-automation-session, monitor-test-run, run-automation-suite and run-interactive-session. The two commands are /doctor and /setup. The hook, SessionStart, runs when a session starts.